`reference/known-systems.md` is the file from which the Claude for Manufacturing `custom-connector` skill has Claude quote setup steps word for word. Steps for the plugin's four supported connectors come from its setup-steps table. Steps for an MCP that a vendor publishes itself, such as Limble's or Onshape's, come from its "Vendor-published MCP" table. The skill says never to paraphrase a row and never to add a step the row does not contain. It gives two examples of additions that are ruled out: "install it from the connector directory" and "sign in and authorise."